`shopping_agent_sdk`, the Claude Agent SDK runtime of the shopping agent in `anthropics/commerce-agents`, differs from the Messages API runtime in how UI and context are delivered. Presentation payloads are gathered on the toolset and handed back in `result.ui` once the turn ends, so no partial cards are streamed. The runtime also has no Session context block. Instead, the `get_preferences` result carries the profile, saved memory and cart, and two tool descriptions are adapted to state this.